**Q: The built-in Explore agent in Claude Code always runs on haiku, right?**

That stopped being the case in Claude Code 2.1.198. From that release, the built-in Explore agent inherits the main session's model, capped at opus, instead of running on haiku. So the model that Explore uses follows the model of your session, with opus as the ceiling. Version 2.1.198 made a related change to extended thinking: subagents and context compaction inherit the session's extended thinking configuration, which the changelog describes as improving output quality on delegated tasks.